**Our repo's docs are all Markdown, plus a few CSV exports. Can those be uploaded for Claude as they are, or is there a conversion step?**

They can be uploaded without converting them, because .md and .csv files are already plain text. The condition is the content type: give each upload an explicit `text/plain` content type.

Once a file is stored through the Files API, a Claude API `document` block refers to it with `"source": {"type": "file", "file_id": file_id}`, where `file_id` is the `id` that the upload returned. Conversion is needed for formats that the `document` block doesn't support, such as .docx and .xlsx. Those have to be turned into plain text, which then goes directly in the message content.